**I'm new to administering Claude Enterprise. How do I give a group one shared monthly budget, and can I script it through the Admin API?**

Scripting isn't possible for now, because pooled budgets aren't available through the Admin API yet. Set one in the admin settings instead:

1. Open Organization settings > Usage > Spend limits > By group/tier.
2. Open the group's menu and select "Edit limit."
3. Enter a Monthly pooled budget. A Member monthly limit is optional.

If the group has no spend limit yet, click the add button on that same tab and set the pooled budget while you add the group.